**Four-step migration away from a multiple-choice prefill**

A prefill such as `{"role": "assistant", "content": "The answer is ("}` closes `messages` so that Claude writes a letter next. Only Claude 4.5 and earlier models accept it. To move the Messages API request to another model:

1. Switch the model and delete the `assistant` message.
2. Have the system prompt ask for the answer's letter only.
3. Raise `max_tokens` to fit the whole response.
4. Take the letter from the response's `text` block.

For step 3, thinking tokens count toward `max_tokens` too on models where thinking is always on or on by default.